`callId` and `callLogId` are two fields of Zoom Smart Embed events, and they show up at different points. The Smart Embed Event Contract, a reference in the phone skill of the partner-built Zoom plugin for Claude, notes that `callId` appears early in the call lifecycle, while `callLogId` appears in completion-oriented events. Both statements are among the contract's field-level reliability notes.